Amara's Claude Code mod handles `tool.call`, and her handler opens with an `if` statement that discards every tool except Bash. She would rather the function not be called at all for the others.

A matcher solves this. In a Claude Code mod, a matcher is a filter passed as the second argument to `on`, between the event name and the hook (the function that handles the event). It is an object, and Claude Code compares its fields with the fields of the event. The hook runs only when every field matches:

```javascript
on('tool.call', { tool: 'Bash' }, async ($, e, next) => {
  $.ui.log('Claude is about to use ' + e.tool)
  return next(e)
})
```

A Bash call has `tool` equal to `Bash`, so the hook runs. A Read call fails the comparison and never reaches Amara's function.